Two brewery groups have merged. One buys its cloud services from Google, the other from Microsoft, and both want the same agent that reorders hops and malt on suppliers' websites. The prototype was written in TypeScript on the Claude API with Claude Fable 5.2, and the developer wonders whether a move forces a model change.

The prototype's basis, the browser and computer use SDK toolsets, is in beta through the Messages API on Claude Models on Google Cloud (Anthropic managed), Claude Models on Google Cloud (Google managed) and Microsoft Foundry (hosted on Anthropic). All three list the same 14 models as the Claude API: Claude Fable 5.2, 5.1 and 5; Claude Mythos 5.2, 5.1 and 5; Claude Opus 5.6, 5.5, 5 and 4.8; Claude Sonnet 5.6, 5.5 and 5; and Claude Haiku 5.5.

Claude Fable 5.2 can stay. Microsoft Foundry hosted on Azure is different: it lists no Claude Fable model.